When a subagent dispatched from Claude Code's agent view isn't running on the model its frontmatter names, look for one of two overrides. An active `/model` choice in the dispatch input takes precedence and is cleared with `/model default`. Launching agent view (a research preview) as `claude agents --model` has the same effect and is fixed by running plain `claude agents`. With neither in place, a prompt that begins with the subagent's name or mentions `@name` starts that one background session on the subagent's `model` value.